Type checking is strict at a print shop whose Python agent lets Claude queue jobs in layout software. The developer can't think of anything a screen capture request would carry, so he considers annotating that parameter with a placeholder type of his own.

He is right that it carries nothing, but a real type exists. In the beta computer toolset of the Anthropic Python and TypeScript SDKs, four tools have no input fields: `screenshot`, `cursor_position`, `left_mouse_down`, and `left_mouse_up`. Their methods still have input types, kept in the same place as every other computer input type: `anthropic.types.beta` in Python and `@anthropic-ai/sdk/resources/beta` in TypeScript. In his `BetaAbstractComputerToolset20260801` subclass, the `screenshot` method's `input` is a `BetaComputerScreenshotInput`.

```python
from anthropic.types.beta import (
    BetaComputerCursorPositionInput,
    BetaComputerScreenshotInput,
)
```

```typescript
import type {
  BetaComputerCursorPositionInput,
  BetaComputerScreenshotInput
} from "@anthropic-ai/sdk/resources/beta";
```